**Loading several skills with one prompt**

Up to 5 skills could be loaded by a single Claude Code prompt once version 2.1.199 shipped on July 2, 2026. The skills had to lead the prompt, written one after another as slash commands, as in `/skill-a /skill-b do XYZ`. Previously just the first one in such a prompt was loaded. This pattern is called a stacked slash-skill invocation.